A cancer genomics scientist pooled paired RNA and ATAC data from several samples, and his plot separates cells mainly by sample. According to the troubleshooting table in the MultiVI reference of the bio-research plugin's scvi-tools skill, when batch dominates a MultiVI result the cause is strong technical effects, and the fix is to ensure `batch_key` is set. This parameter is the name of the batch column. In the reference's `analyze_multiome` function it is optional and defaults to `None`, so it has to be passed explicitly:

```python
mdata, model = analyze_multiome(
    adata_rna,
    adata_atac,
    batch_key="sample"
)

sc.pl.umap(mdata, color=['leiden', 'sample'])
```

The function hands the key on to `scvi.model.MULTIVI.setup_mudata` and also uses it when selecting highly variable genes. The UMAP plot colors cells by Leiden cluster and by sample.